Nothing prevents a developer from reaching sessions or events from a shell: every Claude API resource is exposed as a subcommand of `ant`, the Anthropic CLI, and `ant` talks to the same API as the SDKs. What differs is the customary location of the call. Relatively static resources such as agents and environments are managed from a repository, CI or terminal, while per-task work sits in application code. That convention is summed up as "CLI for the control plane, SDK for the data plane".